**Would polling until my background job completes, then retrying the summarize call with the same history, get past the 400?**

Waiting won't fix it. With async tools, a `tool_result` block can have `status: "running"`. Any request that sets the `compaction` parameter (on-demand compaction, beta header `compact-2026-09-04`) returns a 400 error when its `messages` contain a block like that.

The error depends on what is in `messages`, and the tool's real state doesn't change it. After the job has finished, a history that still holds the `status: "running"` block is rejected the same way, and it stays rejected for as long as the block remains there. Before retrying, look through the messages you're sending for a `tool_result` with that status.